An engineering lead named Tunde is cautious about new features. Before his team adopts Anthropic's updated web search, he asks whether filtering results with code is an untested idea or something with a history.

Anthropic addressed this when it announced dynamic filtering on February 17, 2026. Dynamic filtering means that Claude writes and runs code to trim search results before they enter the context window. The company said it had previously found this technique effective across other agentic workflows. It had also added tools such as code execution and programmatic tool calling to its API to support the technique natively. Dynamic filtering brought those same techniques to the web search and web fetch tools. Tunde can tell his team that, by Anthropic's account, the approach was first used in other agent work and was then extended to searching and fetching web pages.